Default effort is the value that the effort parameter takes by default on the Claude API, and it depends on the model. For Claude Sonnet 4.6 it is `high`. Among current models, Claude Fable 5.2 has the same `high` default, whereas Claude Opus 5.6, Claude Sonnet 5.6 and Claude Haiku 5.5 default to `medium`. Effort steers how much a model thinks under adaptive thinking.